**Rename the type or relocate it? Go, C# and Java compared**

Moving a Claude Models call to the beta namespace for API version `2026-10-21` changes its params type in one of two ways. In C# and Java the names `ModelListParams` and `ModelRetrieveParams` survive, and their home becomes `Anthropic.Models.Beta.Models` or `com.anthropic.models.beta.models`. In Go, where `Betas` left `ModelGetParams` and `ModelListParams`, the name itself differs: `client.Beta.Models.List` takes `anthropic.BetaModelListParams`.

```csharp
// C#
using Anthropic.Models.Beta.Models;

var page = await client.Beta.Models.List(new ModelListParams { Betas = [beta] });
```